**Default effort values on the Claude API**

The effort parameter steers how much a Claude model thinks under adaptive thinking. Its Claude API default differs by model:

| Model | Default effort |
| :-- | :-- |
| Claude Fable 5.2 | `high` |
| Claude Opus 5.6 | `medium` |
| Claude Sonnet 5.6 | `medium` |
| Claude Haiku 5.5 | `medium` |

When a model is listed with no default effort value, it does not support the parameter.